The build pipeline of a flashcard study app uses a federated identity with administrator reach. It creates workspaces happily, then fails on the agent definition, which surprises the engineer who expected broad rights to cover everything.

On the Claude API, what a federation profile can manage through the Anthropic Terraform provider depends on the OAuth scope in its federation rule. Claude Managed Agents resources need a rule with `workspace:developer`, and no other scope works, including `org:admin`. Organization resources, such as workspaces and service accounts, need a rule with `org:admin`. The agent step therefore needs a `workspace:developer` rule.

How the token arrives decides which requirements apply. A token from the federation environment variables counts as a federation profile. A token in `ANTHROPIC_AUTH_TOKEN`, or in the provider block's `auth_token`, counts as the credential that it came from.